**From 3.92 to 7.86**

An evaluation score of 3.92 became 7.86, more than twice the starting figure, after one prompt was revised to tell Claude exactly what elements its answer needed. The revision added a numbered list of output guidelines, which are qualities the response should have. The prompt under test asked for meal plans, and the result comes from Building with the Claude API, a course on Claude Academy. The figures describe that one test.